**Cloud marketplaces usually lag behind. If I call the Claude API directly rather than Amazon Bedrock, do I get a non-beta version of context editing?**

Switching won't change the status. Context editing, which clears selected content such as old tool results and earlier thinking blocks from a growing conversation, is in beta on every platform that supports it. That includes the Claude API itself, alongside Amazon Bedrock, Claude Platform on AWS, Claude Models on Google Cloud and Microsoft Foundry. Changing models won't help either, since the feature is in beta on every model, from `claude-haiku-4-5-20251001` to `claude-opus-5-6`. The API that offers it is the Messages API, and its required beta header is `context-management-2025-06-27`.